An endpoint administrator plans to push a new configuration at midday, while staff have conversations open and several long jobs running. She wants to know whether open work will pick up the change and what might be interrupted.

In third-party (3P) deployments, Claude Desktop v18.19841.1 (2026-12-01) changed how open chats, tasks and local Code sessions react. After a change to Desktop's configuration, Claude Code's managed settings or `managed-mcp.json`, the next message usually restarts Claude Code and continues. A plugin change does the same, though for Code this holds only on macOS.

A task's background work can end when this happens. Since her colleagues have long jobs running, she can schedule the push for a time after those jobs finish.